People who are not current members of any organization in a Claude Enterprise enterprise are filtered out when the Admin API lists a group's members. That filtering can leave a page below the requested size in the middle of the results: a request with `limit=50` might return 47 entries with more still to come. Counting entries is therefore an unreliable stopping rule for `GET /v1/organizations/rbac_groups/{rbac_group_id}/members`. Keep paging for as long as `has_more` is `true`.